Testing several secondary endpoints raises a multiplicity question, and the clinical-trial-protocol skill in Anthropic's anthropics/healthcare repository offers three answers: test them hierarchically in a stated order, apply a Bonferroni or Holm adjustment, or make no adjustment and treat them as exploratory. Between two and five such endpoints are analyzed among all randomized participants (the ITT population), each producing a mean difference, odds ratio or hazard ratio with 95% confidence interval and p-value from ANCOVA, logistic or Cox regression. This plan forms protocol subsection 9.4.3.